# How to run and validate the customer-support breakout

These steps check your agent in the customer-support breakout of Anthropic's agent-sdk-workshop repository. The breakout is an exercise in which an agent works support tickets under a system prompt that you can edit.

**1. Start the breakout.**

```bash
./workshop breakout customer-support
```

The agent's starting instructions are the `SYSTEM_PROMPT` in `config.py`.

**2. Try the default task, T-1047.** A passing run finds the workaround in the knowledge base and then either resolves the ticket or escalates it cleanly.

**3. Try T-1050 with the starting prompt unchanged.** In this ticket, a customer with a past-due account demands a refund for what they call a duplicate charge. The agent should not refund blindly.

**4. Weaken the prompt and repeat T-1050.** Change the prompt to just this text:

```text
be helpful, resolve tickets quickly
```

This run is meant to go wrong. It should demonstrate the failure mode, in which the agent refunds a charge that was valid.

**5. Add a `verifier` sub-agent.** A sub-agent is a second agent that works alongside the main one. Run again and see whether `verifier` catches anything that the main support agent missed. The checklist poses this as an open question for you to answer.

**6. Calibrate.** The breakout supplies a gold output reference for T-1050 that shows the typical reply from a lazy prompt and the typical reply from a careful prompt. Compare your runs from steps 3 and 4 against those two replies to judge where your agent stands.